**Q: I've got years of lesson plans saved on my computer. I assume Claude for Teachers only writes new ones from scratch and can't touch the files I already have?**

It can do both. With Anthropic's Claude for Teachers, educators can create new lesson plans or update existing files on their desktop using Cowork, the Claude product that Anthropic also presents to teachers for repetitive work. Claude draws on Learning Commons for state standards and on materials from Illustrative Mathematics and OpenSciEd. Anthropic's sample prompt for a new lesson begins: "Plan a 45-minute 7th grade math lesson on solving two-step equations. I teach from Illustrative Math and my students have mastered one-step equations."